**Q: Short version, please: what does Canva get out of Claude?**

Anthropic's Canva customer story lists four benefits. First, Claude democratizes prototyping, meaning employees can create designs without specialized tools. Second, it boosts engineering productivity through code generation. Third, team members can quickly write copy in the correct tone and nuance, which the story calls ideal for polishing content and keeping the brand voice consistent. Fourth, business teams can create custom solutions independently. These are the story's claims about Canva, a design and collaboration platform with over 5,000 employees that gave its teams Claude for Work.